**Worked example: planning for rate limits before writing a client**

A team is about to integrate a vendor API and wants to avoid learning its rate limits from an outage. This example applies the advice in Anthropic's article "How to integrate APIs seamlessly," dated October 27, 2025.

The team cannot reuse assumptions from an earlier vendor, because the article notes that each vendor implements rate limiting differently. Some count requests by user, others by IP address, and some by API key.

A developer pastes the vendor's documentation into Claude, or uses its web search feature, and asks for "integration risks ranked by likelihood." The article says this request highlights specifics in the specification, including rate limit thresholds, required headers and field-level nullability, which is whether a given field may be empty.

The task list improves as a result. A ticket that once read "implement error handling" becomes, in the article's wording, "add exponential backoff for 429 responses with jitter to prevent thundering herd." A 429 response signals too many requests, exponential backoff lengthens the wait after each failed attempt, and jitter randomizes that wait so clients do not return together. This addresses a pattern the article warns about in hand-built code, where the first retry mechanism is too aggressive and creates cascade failures, and the backoff needs tuning after all clients retry simultaneously during an outage.

With the client implemented, the developer asks Claude Code, Anthropic's terminal tool, to "Create tests that reproduce this rate limit scenario" and to run them. When they pass, "Commit these API changes and open a PR" produces commit messages and a PR description linking the changes to their test coverage.